**What is a "take-over" in the tool runner?**

*Saw the term. TypeScript user. What do I send?*

A take-over denies a tool call from the loop of the Claude SDK tool runner (beta). Inspect the tool call in the assistant message the runner yields, then send that message yourself along with a `tool_result` for every call. In TypeScript, with `toolResults` holding those blocks:

```typescript
runner.pushMessages(
  { role: "assistant", content: message.content },
  { role: "user", content: toolResults }
)
```

Push only the assistant turn and the tools still run. Limit the number of turns as well. The technique stops the function in TypeScript, Java, PHP, and Ruby. It doesn't in Python or C#, and Go has no take-over. For human approval, the manual loop remains the recommendation.